Hamid has defined his solar-installation assistant's model and instructions, yet he hasn't said anything about where its work will run. He wants a hosted workspace with restricted network access that can still pull in software packages.

In Claude Managed Agents (beta, header `managed-agents-2026-04-01`), that choice is an environment, and a session is created from two pieces: a reference to the agent and an `environment_id`. A `cloud` environment with `limited` networking and `allow_package_managers` set to `True` matches his needs. In Python, with `agent` returned earlier by `client.beta.agents.create(...)`:

```python
environment = client.beta.environments.create(
    name="weather-env",
    config={
        "type": "cloud",
        "networking": {"type": "limited", "allow_package_managers": True},
    },
)

session = client.beta.sessions.create(
    agent={"type": "agent", "id": agent.id, "version": agent.version},
    environment_id=environment.id,
)
```

He creates the environment once and passes its `id` to later sessions too. For Amazon Bedrock, he would read Claude Managed Agents for Amazon Bedrock first.